**Where do I register a webhook so the Compliance API sends us new Claude Enterprise chats?**

The Compliance API works in the opposite direction. Your organization is the caller: you make requests to Anthropic's API after the fact and retrieve activity, chats, files, projects, session transcripts, and users for audit and export.

The feature in which Anthropic calls you is Inference hooks, also for Claude Enterprise organizations. It sends the transcript of each governed inference request to your AI security server before inference runs. A server that archives each transcript and always returns `allow` gives you a push-based alternative to polling the Compliance API. That route has gaps: system prompts are never sent, and content provided outside a message, such as project instructions, might not be inspected.